The greeting cards coming out of a print shop's test run carry brackets and field names instead of a clean verse. The Python script behind them writes `message.content` straight onto the card, as if it were a string.

With the Anthropic Python SDK, the message that `client.messages.create(...)` returns keeps its output in `message.content` as content blocks, and each block has a `type`. The reply text sits on the blocks whose type is `"text"`. The fix is a loop that checks `block.type == "text"` and reads `block.text` from the blocks that match.

```python
from anthropic import Anthropic

client = Anthropic()

message = client.messages.create(
    max_tokens=1024,
    messages=[{"role": "user", "content": "Write a short birthday verse."}],
    model="claude-opus-5-6",
)

for block in message.content:
    if block.type == "text":
        print(block.text)
```